Enterprise Frontier Safeguards (EFS) can be offered to customers in beta on five platforms, and two have their own setup path. Amazon Bedrock (bedrock-runtime) has a dedicated guide, Offer Enterprise Frontier Safeguards on Amazon Bedrock, for applying and setting up. Claude Models on Google Cloud (Google managed) uses the Google Cloud setup steps for platforms in place of the standard steps. The remaining three are the Claude API, Claude Platform on AWS and Claude Models on Google Cloud (Anthropic managed).